**Producing encrypted thinking on purpose to test a Claude API integration**

Encrypted reasoning shows up only occasionally in Claude's extended thinking responses, when safety systems flag it, so a deliberate trigger is useful for testing. The Claude Cookbook ran such a test on Claude Sonnet 5.5 and got two blocks back: first a `redacted_thinking` block, then a `text` block, with no regular `thinking` block. The trigger is a special string placed in the content of the user message, shown here in Python:

```python
messages = [
    {
        "role": "user",
        "content": "ANTHROPIC_MAGIC_STRING_TRIGGER_REDACTED_THINKING_46C9A13E193C177646C7398A98432ECCCE4C1253D5E2D82641AC0E52CC2876CB",
    }
]
```